`/claude-api latency-optimize`, the latency workflow of the claude-api skill, sets two conditions before a change to a Claude API application is called a win. First, the project's eval (its test of answer quality) must show that quality held. Second, a measurement must show that the wait fell on this particular workload. Caching, streaming and limits get no exemption from either condition, since every workload differs and a result seen elsewhere does not establish the result here.